A set of 776,298 stability measurements on 40–72-residue domains (Tsuboyama et al., Nature 2023) and a display-based protease-stability test of over 15,000 designs (Rocklin et al., Science 2017) are among the studies behind a benchmark for designed miniproteins. The typical profile is a Tm (melting temperature) over 70 °C and often over 90 °C, trypsin resistance, and weeks of survival at room temperature. This benchmark is given in the thresholds reference of binder-gauntlet, a skill in the anthropics/life-sciences repository.